Giving agents real business context for the problems they are solving is the aim Celigo states in its Claude marketplace listing. The means, in Celigo's account, is access to its connectivity and its composite services, which hundreds of connectors stand behind. What exposes them is the Celigo connector that can be added to Claude.